A partner has wrapped up a vendor contract review and wants it off her list of live work. She hesitates, since the firm may later need to look back at who was on the other side.

Closing the matter will not lose it. In the privacy-legal plugin of Anthropic's claude-for-legal repository, the matter-workspace skill archives a matter (one client or engagement's files) with this subcommand:

```
/privacy-legal:matter-workspace close vendor-xyz-nda
```

The `close` subcommand moves the matter's folder from `matters/<slug>/` to `matters/_archived/<slug>/` and logs the close date in that matter's `history.md`. It never deletes the folder. The skill states that archiving is not deletion: closed matters remain readable for retention and conflicts purposes. The partner's finished review stays on disk in the archive, readable but no longer active.